**Comparing two tool families in the Brightcove MCP server**

The Brightcove MCP server connects Claude to a Brightcove video account. Querying video and account analytics is one of its capabilities, alongside creating and configuring players and embeds and creating and managing live jobs and schedules. Its Claude marketplace listing names individual tools, and almost all of the named ones carry one of two prefixes, `ad_insights_` or `analytics_`.

| Prefix | Examples from the listing |
|---|---|
| `ad_insights_` | `ad_insights_get_key_metrics`, `ad_insights_get_attention_index`, `ad_insights_get_ad_placement_rate`, `ad_insights_get_impact_chart`, `ad_insights_list_milestones` |
| `analytics_` (general) | `analytics_get_summary`, `analytics_get_realtime_viewers`, `analytics_get_account_ccu` |
| `analytics_` (live) | `analytics_get_live_events`, `analytics_get_live_timeseries` |
| `analytics_` (SSAI) | `analytics_get_ssai_impressions`, `analytics_get_ssai_ad_requests`, `analytics_get_ssai_session_summary` |

The names in the ad insights family refer to key metrics, an attention index, an ad placement rate, an impact chart and milestones. Names in the analytics family cover a wider spread of subjects, including a summary, real-time viewers, live events and a live time series.

Advertising appears under both prefixes. The tools for SSAI, the term Brightcove's listing uses for a kind of ad configuration, start with `analytics_` rather than `ad_insights_`, so someone looking for SSAI impressions, ad requests or a session summary finds them among the analytics tools.

One listed tool belongs to neither family: `accounts_list_user_accounts` is an account tool with its own prefix.